**A citable DOI does not mean a preprint was peer-reviewed**

A manuscript on bioRxiv or medRxiv can carry a DOI for citation and have its revisions tracked through version control while still being unreviewed. These servers screen submissions at a basic level, looking for plagiarism and non-scientific content, and this screening is not peer review. The warning applies to the preprints that Claude finds and summarizes through the bioRxiv connector.